Shipping a fix to a plugin in a manually maintained Claude organization marketplace (Team or Enterprise) is done by uploading another ZIP file under the existing plugin name, which Claude uses to identify the plugin. The upload becomes a new version and reaches members automatically, with two exceptions: it hasn't passed the organization's security scan, or a specific version was already chosen. Old versions remain, and their files stay readable to any member who can see the plugin.